**Worked example: merging a role policy with the base `desktop` block**

On a Claude apps gateway, the policy with `match: {}` is the catch-all base. A role policy's `desktop` block, which holds Claude Desktop settings, takes any key it leaves unset from the base's `desktop` block, the same way `cli` blocks are filled in.

```yaml
managed:
  policies:
    - match: { groups: [eng-contractors] }
      desktop:
        disableAutoUpdates: false
        disabledBuiltinTools: [Bash]
    - match: {}
      desktop:
        disableAutoUpdates: true
        modelPrefer1mContext: true
        disabledBuiltinTools: [WebSearch]
```

Here is what a member of `eng-contractors` receives.

1. `disableAutoUpdates` is `false`. For ordinary keys set in both places, the role policy's value is used.
2. `modelPrefer1mContext` is `true`, inherited from the base. It makes the model picker show only the 1M context option, and it needs Claude Desktop 2.31226.0 or later on the member's machine.
3. `disabledBuiltinTools` contains both `Bash` and `WebSearch`. The gateway takes the union of the two lists, so leaving `WebSearch` out of the role policy doesn't bring it back. Setting this key needs Claude Code v2.1.232 or later on the gateway server.

`builtinToolPolicy` protects the base in a similar way. If the base gives a tool any value other than `allow`, that value stands even when the role policy sets `allow` for the same tool.

Other arrays and nested objects aren't merged piece by piece. A role policy that sets only `banner.text` replaces the whole `banner` object, and the base's `banner.backgroundColor` is omitted. Under `policy_mode: layered`, the `managedMcpServers` key follows its own merge rule.